**Judging a hotel room beyond the headline rate**

Someone choosing a hotel through Claude may want to see pictures of the place, read reviews, check on breakfast and free cancellation, and know the full amount due. These are the details that LetsFG, a travel booking plugin in the Claude marketplace, says it provides for hotels: photos, reviews, breakfast, free cancellation and the total to pay.